**Q: My kubeconfig already points at the right cluster and namespace. The Claude Code session can just use the current context for Binder Gauntlet jobs, right?**

No. The "Stay in the box" rule in the Binder Gauntlet cluster guide (anthropics/life-sciences repository) has the session spell out both on every `kubectl` command, and never rely on whatever the current context happens to be:

```
--context <ctx> -n <namespace>
```

The same rule covers Slurm, where every `sbatch` submission names the partition. It also forbids cluster-scoped commands entirely, in the words "No cluster-scoped command, ever." You paste this rule, along with the other five, into your first message to the Claude Code session that submits the GPU steps as batch jobs.